**Already connected to Google, yet Claude asks for another sign-in**

Changing a Google file and displaying it rely on two separate things in Claude. The connector handles the edits, while showing the file requires a Google session in the pane next to the conversation. On Claude Desktop, Claude therefore asks the user to sign in there; on the web, the browser's signed-in Google account is used. The right account for the live editing pane is the one already connected to Claude.